Generic chatbot text is worse than having no chatbot: one startup's team reached that finding after early experiments with other models, before it chose Claude. Audiences on Instagram spotted the responses as robotic right away, which wore down creators' trust with followers and paying customers. The team called this a failure of voice, and Anthropic's case study describes it as one of two ways ChatPlace felt AI was failing solo creators.